Reading the output of an autonomous build, Yuki sees "Command blocked by security hook" and wants to know which shell commands the agent is actually allowed to use.

In the Autonomous Coding Agent Demo from Anthropic's claude-quickstarts repository, a bash allowlist permits only specific commands, in four groups:

- File inspection: `ls`, `cat`, `head`, `tail`, `wc`, `grep`
- Node.js: `npm`, `node`
- Version control: `git`
- Process management: `ps`, `lsof`, `sleep`, and `pkill` for dev processes only

Anything outside that list is blocked by the security hook, so the message Yuki saw means the agent tried an unlisted command and the security system worked as intended. If her project really needs that command, she can add it to `ALLOWED_COMMANDS` in `security.py`, the file that handles the allowlist and its validation.